**Q: Just checking my reading of the tinyshop rules: a timestamp with no offset should be treated as invalid rather than assumed to be UTC?**

That reading is right. In tinyshop, the sample shop service in the `pr_review` example data of Anthropic's claude-cookbooks repository, rule 25 of `RULES.md` says times are timezone-aware and in UTC everywhere, and that "A time without an offset is bad input." The file's API rule says bad input answers with status 400.

Under the same "Reports and files" heading, rule 27 deals with lists that are read page by page. Paging through a list must show every order exactly once, with none left out and none repeated.